**Q: Whole-site stats from the Ubersuggest plugin in Claude: what's available?**

The feature you want is domain analysis, which looks at a website's domain rather than a single search term. The Ubersuggest plugin's Claude marketplace listing says it provides traffic estimates, domain authority, ranking keywords (both organic, meaning unpaid, and paid), top pages, top countries and estimated traffic value. The traffic and traffic value figures are described as estimates. Four of the plugin's listed tools carry the domain prefix: `domain_overview`, `domain_keywords`, `domain_top_pages` and `domain_top_countries`. How much data you can access follows your Ubersuggest plan limits.